Beyond literature and discovery research, the Amass Connector listing in the Claude marketplace names five further workflows that the connector can power. They are regulatory intelligence covering the FDA and EMA, drug approval and label comparison, patent landscape and freedom-to-operate research, due diligence and competitive intelligence, and AI agents that require grounded biomedical evidence.